Zingage, the AI agent platform for home care agencies that uses Claude as its reasoning layer, handles multilingual calls natively. It detects the language directly from the caller's speech. At the time of Anthropic's case study on the company, English and Spanish were fully live on the platform, and additional languages were in development.